**The org name is already part of my `subject_prefix`. Isn't adding `repository_owner` to the Claude federation rule redundant?**

It overlaps, and the overlap is the point. In Workload Identity Federation for the Claude API, `subject_prefix` is tested against the `sub` claim of the GitHub Actions identity token, a string that packs owner, repository and trigger together. The token also carries `repository_owner` as a separate claim. Matching it pins the owner explicitly and serves as defense in depth against edge cases in how `sub` is parsed. Put it under `claims` in the rule's `match` block:

```json
"match": {
  "subject_prefix": "repo:your-org/your-repo:ref:refs/heads/main",
  "audience": "https://api.anthropic.com",
  "claims": {
    "repository_owner": "your-org"
  }
}
```